When a third-, fourth- or fifth-grader needs help with a demanding reading, the support comes through re-reading, discussion and vocabulary work, and an easier replacement text is never the answer. Complex text for every student is one of three fixed rules for this grade band; the others allow only text-dependent questions and require writing ahead of speaking in each discussion. Anthropic's `k12-lesson-plan-creation` skill lists these as its non-negotiables for grades 3–5 ELA lessons.